Once an admin access token sits in `ANTHROPIC_AUTH_TOKEN` and `ANTHROPIC_API_KEY` is unset, a short Python script can print the ID and name of the Claude Platform organization. No credential appears in the code, since the default client of Anthropic's Python SDK reads the token from the environment.

```python
client = anthropic.Anthropic()

organization = client.organization.retrieve()

print(f"id: {organization.id}")
print(f"name: {organization.name}")
```

The request goes to the Admin API's organization info endpoint, which the SDK exposes as `client.organization.retrieve()`.